**Browser use support by model family on four platforms**

The browser use tool (`browser_toolset_20260801`) works through the Messages API on an identical set of 14 models across the Claude API, Claude Models on Google Cloud (Anthropic managed), Claude Models on Google Cloud (Google managed) and Microsoft Foundry (hosted on Anthropic):

- Claude Fable 5.2, 5.1 and 5
- Claude Mythos 5.2, 5.1 and 5
- Claude Opus 5.6, 5.5, 5 and 4.8
- Claude Sonnet 5.6, 5.5 and 5
- Claude Haiku 5.5